After adding a batch of newly acquired clinics to her company's list of approved Claude organizations, a network administrator sees requests fail with status 400 and "Malformed anthropic-allowed-org-ids headers." The list is spread over several header lines, and she needs to know where to look.

This error belongs to Tenant Restrictions, Claude's network allowlist for Enterprise plans and Console organizations. A long list can be split by appending `;n=K` to the base `anthropic-allowed-org-ids` header, where K declares the total number of lines, with continuation headers `anthropic-allowed-org-ids1` through `anthropic-allowed-org-ids{K-1}`. The malformed message has three causes: the `;n=K` value is invalid, a declared continuation slot is missing or extra, or the whole allowlist exceeds 500 UUIDs. She should confirm that K is no more than 10, that the lines sent match K, and that the UUID total stays within 500.